Sites blocked in the Enterprise Admin Console can become reachable by Claude when Claude Desktop falls back to a temporary device profile during an outage of its bootstrap configuration source (`bootstrapEnabled` set to `false`). To avoid it, transfer the console's **Browser site permissions** into the keys limiting which sites Claude may open. The built-in browser itself, if it was enabled in the console, stays on only when the profile sets `builtinBrowserEnabled` to `true`.